`error.details.error_code` is the response body field where the Claude API's Retrieve Message Batch results endpoint reports its specific error codes. Three values are listed for this endpoint: `claude_code_key_creator_not_member`, `cmek_key_disabled` and `organization_on_hold`. All three come with HTTP status 400. They are not the only possible failures, because any method, including this one, can also return the general HTTP errors.